A backend developer reading through an agent harness for the first time wants to know where the program looks for its instructions. She has a copy of them in the container, but she is unsure which folder the code searches when it runs.

In the Long-Horizon Coding Agent Demo, the archived repository anthropics/riv2025-long-horizon-coding-agent-demo, the script `claude_code.py` needs the directory `prompts/<project_name>/`. It picks its starting point with this line:

```python
current_dir = os.environ.get('PROJECT_ROOT', os.getcwd())
```

If the environment variable `PROJECT_ROOT` is set, the search begins there. Otherwise it begins in the current working directory. LEARNINGS.md points out the consequence: when `claude_code.py` is spawned as a subprocess, its working directory is the cloned target repo, for example `/app/workspace/agent-runtime`. Without `PROJECT_ROOT`, the script therefore looks for prompts inside the cloned target repo.